**File names on `@` include lines**

The name on an `@` include line in the root `REVIEW.md` of Claude Code's Code Review has to match the file's name exactly, including upper and lower case, and it can't contain spaces. For a file called `review-api.md`, the line is `@review-api.md`. When the name matches no file beside `REVIEW.md`, the line stays in `REVIEW.md` as plain text. The review's check run doesn't report such a line as a skipped include.